**We've accumulated a lot of Claude API keys across the team. Is the Console the only place to manage them, or is there an API for it?**

There is an API: key management for Developer API keys can be done with the Admin API.

Keep the two similarly named credentials straight while you plan this. Developer API keys are the secrets your applications use to call Claude, and they're what you would be managing. An Admin API key is a separate kind of key, used to manage an organization. In the Claude Console, the API keys page at `platform.claude.com/keys/api-keys` is where you click **Create key** to make a Developer API key, provided your role allows it.